A brewery-tour operator has a sister brand whose Anthropic organization negotiated terms under which its data isn't retained. The operator is setting up Claude through Google Cloud, intends to take over the sister brand's itinerary writer, and assumes those terms apply company-wide.

That arrangement is zero data retention (ZDR), and it doesn't follow the workload. Claude Models on Google Cloud (Anthropic managed), the Claude API run by Anthropic through a Google Cloud project, has its own Anthropic organization. A ZDR arrangement on another organization doesn't carry over to it.

To request ZDR for the new organization, the operator contacts its Anthropic account representative. It also asks about the specific models involved, because a ZDR arrangement might not apply to every model. The itinerary writer relies on ZDR today, so the data retention terms get reviewed before it moves.